**Claude responses and reproduction of training data**

Claude is subject to techniques that Anthropic uses to lower the chance of data from its training data being reproduced. These techniques can reduce the likelihood of reproduction, which is different from a guarantee. A person who has a concern about their personal data being included in a response provided by Claude can contact Anthropic. This route appears in Anthropic's guidance for consumer products such as Claude Free, Pro and Max.